Baremetrics, the read-only analytics plugin in the Claude marketplace, has four tools for metrics and one for cohorts among its 17. The metrics tools are `get_metrics_summary`, `get_metric`, `get_metric_customers`, and `get_metric_plans`. Cohorts are handled by `get_cohorts`. Like the rest of the plugin, these five tools read Baremetrics SaaS analytics data and do not change it.